**I've written SQL for years and my rule is that anything I select without aggregating goes in GROUP BY. Does Claude's `sql-queries` skill agree, and does it flag any dialect quirks?**

It agrees. The `sql-queries` skill in Anthropic's Data Analyst plugin (anthropics/knowledge-work-plugins) handles GROUP BY errors by stating that all non-aggregated columns must be in the GROUP BY clause. It notes one exception: BigQuery allows grouping by alias.

A step from the skill's CTE example follows the general rule:

```sql
SELECT
    plan_type,
    COUNT(*) as user_count,
    AVG(session_count) as avg_sessions,
    SUM(total_revenue) as total_revenue
FROM user_metrics
GROUP BY plan_type
```

The only column outside an aggregate function is `plan_type`, so it is the one listed in GROUP BY.